Porting a Messages API request between Anthropic SDKs means rewriting the model constant, even when the Claude model stays the same. A Rust builder takes `.model(Model::ClaudeOpus5_6)`. The Java builder uses a dot and capitals: `.model(Model.CLAUDE_OPUS_5_6)`. PHP keeps the capitals but has a double colon, as in `model: Model::CLAUDE_OPUS_5_6`. The Ruby quickstart spells out the namespace too: `model: Anthropic::Model::CLAUDE_OPUS_5_6`. All four expressions select one model, `claude-opus-5-6`.